**`a hook changed this call's input after auto mode reviewed it`**

This Claude Code auto mode denial means a hook or mod changed a call's input after the server reviewed it, so the review doesn't cover what would run. It isn't a judgment that the action is unsafe. Later calls in the same Claude response can be denied with a related reason:

```text
another call in this response was changed after auto mode reviewed it, or could not be confirmed unchanged
```